Notion's shared skills database holds the skills that future Claude sessions draw from in Notion's Claude Managed Agents setup. Completed work feeds back into it: Claude identifies lessons from finished tasks and updates those skills. According to Anthropic's case study of Notion, this means agent performance improves over time without manual maintenance.